**I saved only the summary text. Can I rebuild the thinking block?**

*Our UI kept the thinking summary as a string and discarded the rest. To continue the chat I wrapped that string in a new `thinking` block. The Claude API answered:*

```text
messages.{i}.content.{j}.thinking.signature: Field required
```

*What value should I put there?*

There is no value that you can supply yourself. A thinking block can't be written by hand, and this 400 error means the block was rebuilt without the signature it originally carried. The fix is to send back the block that came in the response.

Change your storage to hold the whole block, signature included. The text isn't what makes a block valid: an empty thinking block that has its signature is fine and goes back like any other.